After pressing Enter in a bakery's cake order chat, shoppers stare at an unchanged page and send the question again. The developer, working in Python with Streamlit, wants the typed text to appear first, then a waiting indicator, then the reply from Claude.

Anthropic's customer support agent example handles new input in that order. Here `chatbot` is an instance of `ChatBot`, a class that wraps the Anthropic Python SDK and calls `claude-opus-5-6`:

```python
if user_msg := st.chat_input("Type your message here..."):
    st.chat_message("user").markdown(user_msg)

    with st.chat_message("assistant"):
        with st.spinner("Checking on that..."):
            response_placeholder = st.empty()
            full_response = chatbot.process_user_input(user_msg)
            response_placeholder.markdown(full_response)
```

The `st.chat_input` call supplies the shopper's text, and the next line echoes it as a user message. Inside the assistant message, `st.spinner` wraps the call to `process_user_input`. The returned text is then written into the `st.empty()` placeholder with `.markdown(full_response)`.